Every step and command that says `mcp-tunnel` needs a substitution when you run it for an additional MCP tunnel stack in Claude Enterprise, and that holds after setup as well as during it. On Docker Compose the deployment directory changes, on Argo CD the Application and its namespace change, and on Helm the release and the namespace change. The replacement text is the new install's own name, for example `mcp-tunnel-3`, and it doesn't apply to the existing install.